**Q: We're rebranding. I figured swapping the logo on our live Sign in with Claude app is cosmetic and skips review. Right?**

A logo swap does trigger review. With Sign in with Claude, currently in beta, a live app returns to review when it gets a new name, logo, or homepage. A new redirect URI has the same effect unless the domain rules exempt it, as they do for a URI on `localhost`. Each of these changes saves immediately.

People can usually keep signing in while the review runs. What they see is different, though: your homepage's hostname appears where the app's name and logo would be. Take more care with a new homepage hostname, because that restricts sign-in to test users until Anthropic approves it.